A tool's description goes to the Claude API only when you supply one, and in the Anthropic Go SDK you supply it through a constructor instead of a bare string:

```go
tool := anthropic.ToolParam{
	Name:        "get_coordinates",
	Description: anthropic.String("Returns the latitude and longitude of an address."),
	InputSchema: GetCoordinatesInputSchema, // your tool's schema
}
```

Most optional primitives in the SDK's request structs work this way. Left alone, they are skipped because of their `omitzero` tag; set with `anthropic.String` or `anthropic.Int`, they are sent, even when the value is zero, as with `anthropic.Int(0)`. The type that gives them this behavior is `param.Opt[T]`.